# Runbook: decommissioning a test environment for Managed Agents (Go)

Use this procedure when a team has finished with a Claude Managed Agents environment, the object whose ID (`env_...`) each session receives as `EnvironmentID`. The calls come from the `client.Beta` namespace of the Anthropic Go SDK.

**Step 1. Survey the environments.** `List` needs no ID, just the context and its params.

```go
environments, err := client.Beta.Environments.List(ctx, anthropic.BetaEnvironmentListParams{})
```

**Step 2. Retrieve the candidate.** `Get` adds the environment ID, and its params struct may stay empty.

```go
env, err := client.Beta.Environments.Get(ctx, environment.ID, anthropic.BetaEnvironmentGetParams{})
```

**Step 3. Remove test sessions that nobody needs.** A session is deleted by its own ID. Check the error that comes back.

```go
_, err = client.Beta.Sessions.Delete(ctx, session.ID, anthropic.BetaSessionDeleteParams{})
if err != nil {
    panic(err)
}
```

**Step 4. Retire the environment in one of two ways.**

If any session still references the environment, deletion is ruled out. Archive it instead: the environment turns read-only, and the existing sessions continue.

```go
_, err = client.Beta.Environments.Archive(ctx, environment.ID, anthropic.BetaEnvironmentArchiveParams{})
```

If no session references it, deletion is possible. That condition is a requirement of the call.

```go
_, err = client.Beta.Environments.Delete(ctx, environment.ID, anthropic.BetaEnvironmentDeleteParams{})
```

**Notes for the operator.** `Get`, `Archive` and `Delete` have the same three-argument shape of context, environment ID and params, so the calls in steps 2 and 4 differ in method name and struct type. Every snippet returns `err`, and each needs the same check that step 3 shows in full.